A Claude Enterprise team that uses its own encryption key (customer-managed encryption keys, CMEK) won't receive exported telemetry for a scheduled task's cloud runs in the unified Claude experience, where chat and Cowork are combined. The cloud-run portion of a chat in that experience isn't exported either. Both cases count as Cowork sessions in the cloud, for which CMEK turns off OpenTelemetry export.